**Can a Claude Code hook switch on bypassPermissions mid-session and save it as my default?**

Sometimes for the first part, never for the second. A `setMode` entry with `bypassPermissions`, returned by a `PermissionRequest` hook, works only when bypass mode was already available at launch. That means the session started with `--dangerously-skip-permissions`, `--permission-mode bypassPermissions` or `--allow-dangerously-skip-permissions`, or with `permissions.defaultMode: "bypassPermissions"` in user, `--settings`, or managed settings. Without one of those, the entry does nothing. It also does nothing when `permissions.disableBypassPermissionsMode` turns the mode off or when the session starts in restricted mode.

Claude Code never persists `bypassPermissions` as `defaultMode`, whichever `destination` the entry names. In Claude Desktop v5.1231.0 or later, hook `setMode` entries are ignored altogether in local sessions and SSH sessions to macOS or Linux.